**Our self-hosted Agent Proxy's systemd unit sets `XDG_DATA_HOME`, and the VM sits behind a corporate egress proxy. Does the `download` command need adjusting?**

It does, in two ways. Run `claude self-hosted-agent-proxy download` with the same key file and the same corporate egress proxy settings that you use for `claude self-hosted-agent-proxy doctor`. And because your unit sets the `XDG_DATA_HOME` environment variable, insert `env XDG_DATA_HOME=<path>` right after `-H` in the `sudo` command:

```bash
sudo -u agent-proxy -H env XDG_DATA_HOME=<path> /var/lib/agent-proxy/.local/bin/claude self-hosted-agent-proxy download --key-file /etc/agent-proxy/agent-proxy-key
```

The `doctor` command needs that same `env` addition. A unit that doesn't set `XDG_DATA_HOME` needs it for neither command. Use your unit's account and the path to its Claude Code if they differ from the example.